**Q: Does an artifact have to be used by a whole team to count as "living" in the Claude Code team's scheme?**

It doesn't. In Kevin Martin's December 16, 2026 article on the Claude Code team's use of Artifacts, a living artifact is one someone comes back to on an ongoing basis, even if that person is only you. It supports ongoing work such as a project or a product launch. Its data is either live through Claude Data or refreshed by a routine (a task Claude runs on a schedule), with the last refresh time shown. Upkeep falls to a named owner or a routine, and it ends when the initiative it supported ends. Examples are a program or project tracker, a standing dashboard, and a reference page.